**Cropping for fine targets in Claude vision**

Cropping is a technique for locating small elements precisely with the Claude API. When Claude downscales an image, small elements lose coordinate precision, so the developer cuts out the region of interest and sends only that crop. The coordinates that come back are relative to the crop and must be offset by the crop origin, the position of the crop's top-left corner in the full image. An alternative is to choose a model on the high-resolution tier, which has larger image limits than the standard tier.